**Q: What can I set on the grep and read tools of a Bedrock agent in Terraform?**

Two things each. In the Anthropic Terraform provider (public beta), the `anthropic_beta_bedrock_agent` resource defines a Managed Agents agent on Amazon Bedrock. Its `tools.agent_toolset_20260401.configs` list holds per-tool configuration overrides. The `grep` entry and the `read` entry in that list share the same two attributes, both optional: `enabled`, a Boolean, and `permission_policy`, a nested object. The first switches the tool on or off for Claude, and the second governs whether its calls are approved automatically or need confirmation.

```terraform
tools = [{
  agent_toolset_20260401 = {
    configs = [
      { grep = { enabled = true } },
      { read = { permission_policy = { always_allow = {} } } },
    ]
  }
}]
```